Letting an agent read one more site can widen the network reach of its sandbox in Claude Managed Agents. Take an environment with `limited` networking where a developer wants `web_fetch` or `web_search` to reach `docs.example.com`. The host has to appear in the environment's list of permitted hosts, and once it is there the session's sandbox can reach `docs.example.com` as well. The shared list behind this side effect is the environment's `allowed_hosts`.